**Q: I heard chat and Cowork have been merged in Claude for everybody now. Why does my Team organization still show them as two separate options?**

The merge doesn't apply to everyone automatically. The new Claude experience, which combines chat and Claude Cowork, is rolling out to Pro, Max, and Ultra plans. On Team and Enterprise plans, it is available where **Chat and Cowork unified** is turned on.

An organization that hasn't turned on **Chat and Cowork unified** keeps chat and Cowork as separate options, which matches what you're seeing. The Claude Help Center has one setup article for owners of Team organizations and another for owners of Enterprise organizations, each covering how to set up and manage the unified experience.